To find which granular OAuth scope goes with a Zoom Mail or Zoom Events endpoint, a developer can look for a pair such as `email:read:msg` and `email:read:msg:admin`. This pairing of a base scope with an `:admin`-suffixed twin holds for each endpoint under Zoom Mail's Drafts, History, Labels, Mailbox, Messages, Messages.Attachments and Settings headings, and under Zoom Events' Tickets, Video On-Demand and Video On-Demand Registrations headings. The endpoint-to-scope tables are kept in `skills/oauth/references/granular-scopes.md`, part of the Zoom plugin (`partner-built/zoom-plugin`) in Anthropic's knowledge-work-plugins repository on GitHub.